**I've used a few outbound platforms, so I expect Unify's Claude plugin has dedicated tools for enrolling in sequences and for managing tasks. Does it?**

It has both. The Claude marketplace listing for Unify shows four tools related to sequences: `create_sequence_enrollment`, `get_sequence_enrollment`, `delete_sequence_enrollment` and `delete_sequence`. Three of those are named for enrollments in a sequence, and `delete_sequence` is named for the sequence itself. For tasks, the listing shows three tools: `create_task`, `complete_task` and `delete_task`. Watch the similar names when reading the list, since `delete_sequence` and `delete_sequence_enrollment` are two distinct tools in the Unify plugin.